Most alerts from a solar installer's security reconciler are held for a second run, which filters out late events. The developer asks whether any mismatch is too urgent for that delay.

One is, in the Security posture daily check on the Claude Platform Compliance API. All of these conditions hold:

- The control's newest stored activity is `attested`, `changed`, or `renewed`, with Completed (`completed`).
- Its `created_at` is later than your first run, the `evaluated_at` of the organization's first 200 from the Security posture endpoint.
- On the first run that compares the activity, `attestation` is `null`, and `status` is `failed` with a `current_value`.

The verdict is Look into, because the Security posture page may show a failing check as Passed. Flag it for review with no wait. A `failed` status with a `null` `current_value` is a different case and follows the placeholder rules.